Copying and pasting between tabs is how people typically give an AI assistant the context it lacks, whether they are editing a Google Drive document, replying to a Slack thread or updating code in an IDE. Anthropic described this workaround as slow, manual and likely to risk omitting important context, and it reasoned that a model is only as good as the context it receives. The remedy it put forward was the Model Context Protocol, in the October 31, 2025 article "What is Model Context Protocol? Connect AI to your world."